**Q: I assumed that cancelling my Claude subscription would automatically disconnect my bank accounts from Personal Finance. Is that how it works?**

It isn't. Banks that you linked to Personal Finance in Claude stay linked until you unlink them yourself, even after your paid plan ends. You also can't open Personal Finance once the paid plan has ended. If you don't plan to come back, unlink your banks before the plan ends. A cancelled Claude Pro, Max, or Ultra subscription stays active until the end of the current billing period, so you can cancel first and then unlink your banks, provided you finish before that period is over.